**I added my MCP server to Claude and it shows a "Reconnect" label. Does that mean it's ready to use?**

It means sign-in didn't finish. After you add an MCP server to Claude as a custom connector by its URL, the first check is your list of connectors at https://claude.ai/customize/connectors/yours. The connector should appear there. If its entry shows **Connect** or **Reconnect**, the sign-in step is incomplete, and either label points to the same situation. Treat it as a connection problem to debug; server-side logging on your end and the MCP Inspector, a tool for checking MCP servers, help diagnose connection failures.